**One Claude API key for everything, or several?**

Several, if possible. Use different Claude API keys for your development, testing and production environments.

Splitting them pays off in two ways. First, you can correlate usage with your different internal use cases, because each environment has a key of its own. Second, a compromise becomes easier to contain. If the key used for testing leaks, for instance, you can quickly disable just that use case and limit any potential damage, while development and production carry on with their separate keys.